**Refreshing a sales report when the numbers change**

Sales figures move after a report is written. If the report was built from an uploaded CSV, Claude has only that static snapshot, so newer numbers mean exporting a fresh file. To avoid re-exporting, a Claude.ai user can link the tool itself and ask Claude to fetch the latest HubSpot data and regenerate the report. The feature that supplies this live access is a connector.